**Path prefixes** is marked optional in the Claude Tag custom connector form, but a connector on `api.atlassian.com` can't be saved without prefixes for one site. The reason is that the cloud ID in a gateway request's path decides which Atlassian site the request reaches. To find a site's cloud ID, open this address:

```text
https://<your-site>.atlassian.net/_edge/tenant_info
```

The ID then goes, in lowercase, into `/ex/jira/<cloud-id>/` and `/ex/confluence/<cloud-id>/`.